Kenji manages Windows PCs for a staffing agency whose consultants belong to two Claude organizations. He wants Claude Desktop to accept logins from both, and since he has two IDs to store, he is about to pick the registry type meant for lists of strings.

That is the wrong type for `forceLoginOrgUUID`, the Claude Desktop policy key (Team or Enterprise plans) that requires a login to belong to a listed organization. On Windows, multiple organizations go in a string value (REG_SZ) whose data is the JSON text. Kenji should not use a multi-string value (REG_MULTI_SZ). This command, with the real organization UUIDs filled in, sets it machine-wide:

```
New-ItemProperty -Path 'HKLM:\SOFTWARE\Policies\Claude' -Name forceLoginOrgUUID -PropertyType String -Value '["<uuid-1>","<uuid-2>"]' -Force
```

Claude Desktop must then be quit and reopened, because it reads the setting at launch.